**Looking for the "add repo" and "delete repo" calls for a Claude Tag Bundle in the Python SDK. What am I missing?**

The Bundle repositories endpoints offer two operations, get and update, and adding or removing is done with update. Get (`retrieve` in Python) returns both of the Bundle's GitHub lists, `repositories` for write access and `read_only_repositories`. Update replaces each list that you send and keeps the other, so send every current entry plus the new one:

```python
client = anthropic.Anthropic()

result = client.beta.organization.claude_tag.bundles.repositories.update(
    "capp_011CZkZjLP1cWxj5EtMmdgbq",
    repositories=["acme-labs/*", "acme/api", "acme/web"],
)
```

Any repository left out of a sent list is removed. You need an Enterprise Admin API key with `read:claude_tag` to read and `write:claude_tag` to change the lists. The Claude Tag API is in beta (header `experimental-claude-tag-2026-10-21`) and available to Claude Enterprise organizations only.